Consider a request handler that creates a Claude Managed Agents (beta) agent as its first step. Each invocation waits on the create latency for nothing, and each leaves behind another orphaned agent. The cause is setup code sitting in the hot path, meaning the code that executes on every run. The fix is to move `agents.create()` into a setup script or, in Python, behind a guarded `if agent_id is None:` block.